**Why a relayed user message can be ignored on Claude Sonnet 5.5 and Claude Haiku 5.5**

*Symptom.* An agent built on the Claude Messages API runs a tool loop. While Claude is working, the user types a follow-up, and the application relays it as a mid-conversation system message (a `role: "system"` entry inside `messages`) directly after the tool results. On Claude Sonnet 5.5 or Claude Haiku 5.5, the model continues as though the follow-up never arrived.

*Cause.* Both models are trained to resist prompt injection delivered through tool results. A system message that sits right after a tool result might look to them like untrusted text, and they might disregard it.

*Fix.* Move the user's words into the `user` message that carries the tool results, as a `text` block placed after the last `tool_result`:

```json
{
  "role": "user",
  "content": [
    { "type": "tool_result", "tool_use_id": "toolu_01", "content": "12 passed, 0 failed" },
    { "type": "text", "text": "Also update the changelog before you finish." }
  ]
}
```

*What stays in the system role.* Notices written by the application, such as reminders, still belong in a system message, which follows the `user` message shown above. Keep the two kinds of text apart: one block must never contain both an application notice and something the user said.

*Related symptom.* If the ignored text is an application reminder rather than user input, check how often it is sent. Claude Sonnet 5.5 might ignore a reminder that appears after every tool result, including a turn-scoped one (a beta system message with `clear_at: "next_user_message"` that the model sees for a single turn, enabled by the `mid-conversation-system-clear-at-2026-08-21` beta header). On that model, send the reminder less often.